Some Claude Managed Agents (beta) tasks lead the agent to sites that nobody can enumerate beforehand, so an `allowed_hosts` list cannot be written. Only that situation justifies `unrestricted` networking for the cloud environment. A developer who picks it should leave sensitive files and secrets outside the sandbox and trim credentials to what the task requires. Two further steps are worth considering: following the session's events, and moving `bash` from its default `always_allow` policy to `always_ask` or `auto`.